**Shell commands that reach no host in Claude Desktop Code sessions**

When shell commands in a Claude Desktop Code session cannot reach any host, two conditions may have combined. First, the device has a profile or policy that keeps the local configuration, for instance one that sets only an update policy. Second, the user never filled in the host list, so **Allowed egress hosts** still reads **Not set**. Together these switch on Claude Code's sandbox wherever it is able to run, and the sandbox leaves the commands with no reachable host.